Whether a meeting takes place on Zoom, on Google Meet, in a Slack huddle, or face to face with a mobile app capturing it, one Claude-powered product can apply its meeting intelligence to the conversation. Anthropic's customer case study says this functionality reaches all major meeting platforms, with those three given as examples, plus in-person meetings. The product with this reach is Circleback.